**Q: I assumed the dcf-model skill sizes operating expenses as a percentage of gross profit, since EBIT comes off gross profit. Is that how it works?**

A: It is not. The dcf-model skill in the model-builder plugin of Anthropic's financial-services repository bases all operating expense percentages on revenue, not gross profit. Gross profit does enter at the final step, where operating profit is calculated as:

```
EBIT = Gross Profit - Total OpEx
```

Two further principles govern the expense build in its discounted cash flow models. The percentages should decline as revenue scales, which is how the skill models operating leverage. And Sales & Marketing (S&M), Research & Development (R&D) and General & Administrative (G&A) stay as separate line items instead of being merged into one total.